Notes that look like secrets or keys are refused by the server behind one shared team memory connector, as its Claude marketplace listing describes it. The listing also limits what reaches that server in the first place: only what Claude sends in a tool call is received. Both claims are made for KoalaFix, which gives a software team one memory across its AI tools.